**Sorting exercise: where does each piece of activity land?**

The Usage and Cost Analytics API, in its beta reporting by project and project tag (header `analytics-usage-cost-2026-08-24`), assigns usage and cost to rows. Assume a report grouped by both dimensions, where a row with no project ID also has no tag value. Cover the right column and predict each outcome.

| Activity | Outcome |
| --- | --- |
| Dana sends messages in a project chat that starts a claude.ai Research run | The chat's own messages count under the project |
| The same Research run's cost | Part of it goes to a row with no project ID |
| Lee tags a chat that isn't in any project | No project ID, despite the tag |
| A session has a project, but some of its usage had none assigned when it occurred | Some such usage has no project ID |
| Ravi uses Claude Code on his own computer for a colleague's private project that he can't open | Some such usage has no project ID |
| Mia uses Cowork on her own computer for a project she can't open because it's deleted or outside the organization | Some such usage has no project ID |
| A team uses a product that doesn't record a project | No project ID |
| Usage predates the organization's ability to report by project | Most of it has no project ID |

The table covers all six sources of rows without a project ID: usage outside a project, products that record none, the period before project reporting, usage unassigned at the time, projects that a person can't open, and Research. Such rows are expected. They differ from the other expected blank, a row that has a project ID and lacks only the tag value.